A customer support triage bot on Lambda tries to swap its AWS identity token for Claude API access and gets back only `Authentication failed`. The developer has been changing settings at random, since the response says nothing more.

A failed Workload Identity Federation exchange, the step where an identity token is traded for an access token, can return this opaque response: status `401`, type `authentication_error`, message `Authentication failed`. The explanation lives in the Claude Console. The authentication history page at `platform.claude.com/keys/workload-identity?tab=history` shows the deny reason.

The developer should open that page and read the reason before editing anything. For tokens from AWS STS, the most common AWS-side cause is an `iss` mismatch, where the account's STS issuer URL does not exactly match the registered `issuer_url`.